Halfway through adding a cluster to its MCP tunnel in Claude Enterprise, a drone-surveying company saw setup fail. The HTTP forward proxy is now configured, and the engineer can't decide whether to treat this as a new install or a repair.

The first case that applies wins, and a failed setup ranks ahead of all others. The engineer runs setup again. A stack that was simply running, with no failure, would have the change applied instead.

Both paths share the follow-up work. Any setup token is revoked as soon as setup passes, the tunnel's certificate authorities (CAs) are checked by fingerprint, and the tunnel client's `doctor` command confirms that the client uses the forward proxy.

A failure adds one more duty. The engineer finishes the install or procedure that failed, here adding the cluster, and then completes the rest of the repair that was being followed.